**Q: I started Claude Code with `--agent`, sent the session to the background, and resumed it later. Does it keep the agent's prompt and tool limits? And what if I've deleted the agent since then?**

Claude Code v2.1.216 addressed both cases. Resuming or restarting a backgrounded `--agent` session began restoring that agent's system prompt and tool restrictions. Claude Code searched the session's own directory for the agent first, when that workspace was trusted.

For an agent that no longer existed, the session continued with the default tools and the default system prompt, so the agent's restrictions were gone. It opened with a visible warning about this. Previously it reverted to the default agent silently. Background sessions are the ones listed in agent view (`claude agents`), which is in research preview.